`k12-lesson-plan-creation`, a skill in Anthropic's anthropics/k12-teacher-skills repository, tells Claude to keep the teacher posted. Once the teacher has answered the draft offer, a question from the skill's Step 4 that sets the teacher's path, Claude says in one or two sentences what it is about to do. When a task-list or to-do tool is available, Claude also outlines the skill's steps there so the teacher can watch them check off. The only reason to skip the list is that no such tool exists in the conversation.